# How the study plan learns from completed sessions

The law-student plugin in Anthropic's claude-for-legal GitHub repository includes a skill called study-plan, which builds a long-term schedule for bar or exam preparation and saves it in a file named `study-plan.yaml`. The plan is meant to change as the student works, and the record that drives those changes is a list in that file called `session_history`.

Whichever skill ran a session adds to the list when the session ends. Four skills do this: bar-prep-questions, flashcards, drill and irac. The study-plan skill's sample entry looks like this:

```yaml
session_history:
  - date: 2026-05-08
    subject: Evidence
    type: bar-prep-mbe
    n_questions: 10
    score: 6
    weak_subtopics: [hearsay-exceptions, character-evidence]
```

Six fields describe the session: `date`, `subject`, `type`, `n_questions`, `score`, and `weak_subtopics`, which holds a list.

Adaptation happens at one of two moments: the next time the student runs `/law-student:study-plan --update`, or whenever any skill detects that the plan has gone stale. At that point the skill instructs Claude to make four kinds of change.

1. A subject whose scores are consistently low moves up in `priority` and receives more `weekly_hours`.
2. Weak subtopics inside a subject are flagged for the next session scheduled on that subject.
3. A student is falling behind when scheduled sessions do not show up in the history. Claude is told either to compress coverage or to note the gap and ask the student.
4. For a student who is ahead, Claude is told to open up time for deeper drilling on weak subjects.